**How to continue a paused web search turn with the Claude Python SDK**

Web search is a server tool: the Claude API executes it in a server-side agentic loop. A long-running turn might be interrupted, in which case the response's stop reason is `pause_turn`. The fix is to return the paused content unchanged as an assistant message and request again.

```python
import anthropic

client = anthropic.Anthropic()
tools = [{"type": "web_search_20250305", "name": "web_search", "max_uses": 10}]
messages = [
    {
        "role": "user",
        "content": "Search for comprehensive information about quantum computing breakthroughs in 2025",
    }
]

response = client.messages.create(
    model="claude-opus-5-6", max_tokens=4096, messages=messages, tools=tools
)

continuations = 0
while response.stop_reason == "pause_turn" and continuations < 5:
    messages.append({"role": "assistant", "content": response.content})
    response = client.messages.create(
        model="claude-opus-5-6", max_tokens=4096, messages=messages, tools=tools
    )
    continuations += 1

print(response)
```

1. **Test the stop reason after every call.** One continuation may not finish the job, since the resumed turn can pause as well. The `while` condition keeps going until some other stop reason comes back.
2. **Bound the loop.** Limit continuations as you would limit retries. The value 5 is this example's own choice.
3. **Reuse the tool definitions.** The last block of a paused turn can be a `server_tool_use` call that has yet to execute. If the continuation omits that tool, the API answers with a validation error, so both calls pass the same `tools` list.
4. **Append instead of overwriting.** Each continuation response carries only the content generated since the pause. All paused responses therefore have to remain in `messages` in their original order. Dropping an earlier one discards its work and can produce a 400 error.